**Q: I hit send in the Claude Code VS Code extension and got a notice about invisible characters being removed. Did Claude receive my message?**

It didn't. If a notice about removed invisible characters appears when you send a message, nothing was sent. The cleaned text is back in the prompt box, so send it from there if you still want Claude to see it.

A similar-looking message covers pasted text and means something different:

```text
Removed 3 invisible characters from the pasted text
```

The count may be a number other than 3. This one tells you that the text you pasted went in without those invisible characters.